`claude plugin disable` is the shell command that stops a Claude Code plugin without uninstalling it.

```
claude plugin disable
```

Inside a Claude Code session, the `/plugin` command offers the same ability to disable a plugin. Either route turns the plugin off while leaving it installed.